**Return shapes that `build-mcp-server` warns against**

The tool-design reference of the `build-mcp-server` skill, part of the `mcp-server-dev` plugin, names three things an MCP tool should not return. The first is raw HTML. The second is megabytes of unfiltered API response. The third is a bare success with no identifier: if a create operation answers only `"ok"`, the reference explains, Claude can't reference what it made.